**Our middleware post-processes assistant turns before they go back to Claude Opus 5.5. Which operations on the reasoning blocks are risky?**

Claude Opus 5.5 has preserved thinking, meaning the Claude API checks replayed `thinking` blocks against the conversation that produced them. Audit the middleware for four behaviors:

1. Filtering out `thinking` or `redacted_thinking` blocks. Skipping a block because its text is empty counts.
2. Putting the blocks in a different order.
3. Storing their text truncated or re-wrapped. A modified thinking block earns a 400 of its own.
4. Catching a 400, stripping the blocks and retrying without recording that this happened.

On removal specifically, the blocks you keep must form a contiguous window of the original sequence. Dropping from the front or back is fine, while a gap in the middle or a reorder fails the block after the gap.